# Case study: one revocation that silenced two apps

This is an illustrative scenario for teams using App Attest with Claude for Foundation Models, the beta Swift package for Apple's OS 27 betas. App Attest lets a shipped app call Claude with no API key, provided the app is registered as an app integration in the Claude Console.

**What the team had.** An organization admin had created one integration at `platform.claude.com/keys/app-integrations`. The form took a name, a workspace to bill, the Apple Developer Team ID and bundle IDs. It accepts from 1 to 32 bundle IDs, and the admin entered two: a recipe app and a meal-planning app.

**What happened.** The recipe app was retired. The admin opened the App integrations page, which shows integrations from every workspace in the organization, and used the **Workspace** filter to shorten the list. After checking the **Workspace** column, the admin opened the three-dot **More actions** menu at the end of the row, selected **Revoke** and confirmed. The meal-planning app lost access to Claude as well.

**Why.** A revocation acts on the whole integration, including every bundle ID inside it. Outstanding tokens are revoked, and devices can't request replacements. There is no way to reverse it.

**Recovery.** Two steps were needed:

1. The admin clicked **Create app integration** again and registered the meal-planning bundle ID. This requires the admin role. The workspace had to be chosen with care: it can't be changed afterward, and App Attest doesn't work in a workspace with Anthropic Human Review turned off.
2. The developers updated the meal-planning app to use the new integration's client ID.